A data retention exemption is required before an organization on Legacy ZDR (Zero Data Retention) can use Claude under one particular program, and the exemption has to cover that program. Organizations on the beta Enterprise Frontier Safeguards (EFS) offering face a platform condition instead: the combination is available on some platforms. The program subject to these rules is the Cyber Verification Program.